**The directory I'm mounting for my Agent SDK agent overlaps with my home folder. Which dotfiles there hold credentials?**

Several common ones do, and a read-only mount still lets a Claude Code or Agent SDK agent read them. Exclude or sanitize these before mounting:

- `~/.git-credentials` stores Git passwords or tokens in plaintext.
- `~/.aws/credentials` holds AWS access keys.
- `~/.config/gcloud/application_default_credentials.json` contains Google Cloud ADC tokens.
- `~/.azure/` keeps Azure CLI credentials.
- `~/.docker/config.json` has Docker registry auth tokens.
- `~/.kube/config` carries Kubernetes cluster credentials.

Rather than mounting a broad directory, consider copying only the source files the agent needs or using `.dockerignore`-style filtering.